**If I cap `deploy.sh` at two runs per Claude Code session, that's a hard guarantee it can't run more, right?**

No, treat it as defense in depth. `CLAUDE_CODE_SCRIPT_CAPS` takes a JSON object whose keys are substrings compared with the command text and whose values are integer call limits per session. It applies when `CLAUDE_CODE_SUBPROCESS_ENV_SCRUB` is set.

```bash
export CLAUDE_CODE_SCRIPT_CAPS='{"deploy.sh": 2}'
```

That value permits at most two calls to `deploy.sh`. Because matching works on substrings, a shell-expansion trick such as `./scripts/deploy.sh $(evil)` still uses up one of them. The gap is runtime fan-out: when `xargs` or `find -exec` launches the script repeatedly, Claude Code doesn't detect it.